Deepline is a plugin listed in the Claude marketplace for go-to-market (GTM) work. According to its listing, it finds prospects, enriches work contacts and automates GTM workflows. It also tracks account signals, meaning events at companies, and the listing gives hiring, funding and company news as examples of what it follows.